**Can I just talk to Claude out loud? I cook a lot and hate wiping my hands every time I want to ask something.**

Yes, use Claude's voice mode. It lets you hold a complete spoken conversation with Claude: you say what you want instead of typing a prompt, and you listen to Claude's spoken reply instead of reading a written one. That suits moments when your hands are busy but your mind is free, such as cooking. You aren't locked into speaking once you start, either. Text and voice can be mixed within one conversation, so you can talk through a recipe, type something once your hands are clean, and return to voice later, with the earlier context carried over.